Claap, available as a plugin in the Claude marketplace, does three things with sales data: it records calls, it syncs emails, and it labels each customer signal into structured AI fields. Its listing claims that this groundwork allows Claude to reason over the whole sales context and not merely a slice of it. The listing draws a contrast with other tools: "Most connectors hand Claude raw transcripts to wade through. Claap hands it answers."